**Got a 503 deleting a group's Claude Code managed settings. That means nothing changed, correct? Can I resend?**

A `503` does not prove that nothing changed. In the Claude Code Managed Settings API, which is in beta for Claude Enterprise organizations only, a write that comes back with `503` may have applied. That covers `DELETE /v1/organizations/claude_code/managed_settings/rbac_groups/{rbac_group_id}`, so the RBAC Group's settings could already be deleted. Resending is fine, because retrying such a write is safe. If the retry answers `404` with the error code `rbac_group_managed_settings_not_found`, the settings are gone.